An `AttributeError` from `config.budget_tokens` in Python Agent SDK code means a thinking configuration is being treated as an object with attributes. The value is really a `dict`, so the fix is key lookup with `config["budget_tokens"]`. The cause lies in how the SDK declares the variants of `ThinkingConfig`, its extended thinking type: each one is a `TypedDict`, and calling such a class produces a plain dictionary.

```python
from claude_agent_sdk import ThinkingConfigEnabled

config = ThinkingConfigEnabled(type="enabled", budget_tokens=20000)
budget = config["budget_tokens"]
```